**We're on Claude Enterprise. I set a Google Calendar tool to Always allow, yet Claude still stops to ask before changing events. Is that a bug?**

It's expected behavior. On Team and Enterprise plans, Claude can still ask before it makes a Google Calendar change, even when the tool's permission is **Always allow** or the conversation's permission mode is **Auto**.

Those two plans differ in a second way: an Owner or Primary Owner can limit the approval choices available for the Google Calendar connector, so your options may be narrower than you expect. When a prompt appears, read the request and select **Allow once** to approve that change.